**Q: Why does the claude-for-legal policy monitor care about cookie banners?**

Because a consent management platform (CMP) makes promises of its own. The privacy-legal policy-monitor skill in anthropics/claude-for-legal notes that a CMP promises specific cookie categories and purposes, and those can disagree with the privacy policy.

Its example is a policy that says "we use analytics cookies" alongside a CMP that offers "strictly necessary only". The skill calls that a conflict. It also states that EU DPAs, here meaning data protection authorities, and the FTC have both enforced against CMP misconfigurations. Cookie banners and CMPs are one of the surfaces beyond the website policy that the skill includes in its sweep.